`client.beta().sessions().events()` is the beta entry point in the Anthropic Java SDK for reading what happens in a Claude Managed Agents session. Two of its methods read events. `streamStreaming(session.id())` tails live events over server-sent events (SSE), and `list(session.id()).autoPager()` walks through the session's past events. A client that reconnects mid-session needs both calls.

```java
// Past events
for (var past : client.beta().sessions().events().list(session.id()).autoPager()) {
    System.out.println(past);
}

// Live events (direct iteration needs Java SDK 3.3.0+)
try (var stream = client.beta().sessions().events().streamStreaming(session.id())) {
    for (var event : stream) {
        System.out.println(event);
    }
}
```

The snippet shows the calls separately. A reconnecting client opens the stream first, lists the history second and skips duplicate event ids.